**Compaction cannot be re-enabled from settings files or a mod**

Turning compaction back on from a Claude Code settings file, or from a mod through `$.env.set`, was ruled out for one variable on October 26, 2026. After Claude Code 2.1.311, both routes could still use it to switch compaction (conversation summarizing) off, but neither could use it for the reverse. The variable under this restriction is `DISABLE_COMPACT`.